**Replacement controls in Claude Enterprise**

Organization settings, Claude Code's managed settings, and connectors take over from several cloud provider settings when Claude Desktop moves to Claude Enterprise:

- Organization settings control the telemetry and network egress of tasks.
- Claude Code's managed settings control Code sessions' telemetry, SSH host limits, and session retention through `cleanupPeriodDays`. Any SSH host is allowed until a list is set.
- Connectors replace remote managed MCP servers, which the administrator adds as connectors.

The Microsoft 365 connector keeps working after the move.